Marcus runs a two-person bookkeeping practice and wants to leave an agent working on a long task overnight. His worry is waking up to a bill far larger than he planned, so he asks his developer whether a run can be made to stop at a set amount.

Managed Agents, in the beta Sessions API on the Claude platform, has an object for that purpose: `BetaManagedAgentsBudgetLimit`. It is a hard spend ceiling. The session stops issuing new model requests once the tracked list cost reaches `max_list_cost`. The trigger is the tracked list cost, and what halts is the issuing of new model requests.

The developer has to watch the unit. A Managed Agents budget's amount is in cents, so "500" means $5, not $500.